**`helm upgrade` for the sandbox chart after enabling file copying**

`helm upgrade` on the sandbox chart is the last step in turning on file copying (part of the preview Files API) for self-hosted Claude Managed Agents on Kubernetes. It follows the change that sets `sandbox.files.enabled` to `true`. From the top directory of the running release's archive, run it once per environment with that environment's Helm release name, namespace, values files, and any `--set` options:

```bash
helm upgrade cma kubernetes/chart --namespace cma -f cma-values.yaml --wait
```